Tomás teaches high school chemistry and pastes the same formatting instructions into Claude every week to get lab handouts. He heard he could package those instructions for reuse and is ready to spend a weekend building something elaborate.

That packaging is a custom skill, but Anthropic recommends starting simple: use the pre-built skills first to understand how skills work, then create custom ones. The built-in set includes Excel spreadsheet creation and manipulation, Word document creation, PowerPoint generation, and PDF creation and processing.

On a Free, Pro, Max, or Ultra plan, Tomás opens Settings > Capabilities and makes sure Code execution and file creation is enabled, because skills require it. He can then ask for a lab handout as a Word document. Claude decides when a built-in skill is needed, so no explicit invocation is required. After seeing that behavior, he can move on to writing his own.